# Code review: a shell script that fetches a Claude API federation issuer

A teammate submitted this script to look up a federation issuer, which is a registered external OIDC identity provider in the Claude API:

```bash
# ANTHROPIC_API_KEY holds our Admin API key
FEDERATION_ISSUER_ID=github-actions

curl https://api.anthropic.com/v1/organizations/federation_issuers/$FEDERATION_ISSUER_ID \
    -H 'anthropic-version: 2026-10-21' \
    -H "Authorization: Bearer $ANTHROPIC_API_KEY"
```

**The curl command is correct.** It calls Get Federation Issuer, `GET /v1/organizations/federation_issuers/{federation_issuer_id}`, which is the endpoint for retrieving one issuer when you know its ID. The URL and both headers can stay as written.

**The credential must change.** According to the comment on the first line, the variable contains an Admin API key, and this endpoint does not accept those. The bearer value has to be an OAuth access token with the `org:admin` scope, even though the variable is named `ANTHROPIC_API_KEY`.

**The path value must change too.** `github-actions` is the issuer's `name`. The `federation_issuer_id` path parameter takes the ID, a string of the form `fdis_...`.

**The version header is fine.** On this endpoint `anthropic-version` is an optional string header, and sending `2026-10-21` follows Anthropic's own example.

The revised script, using a sample ID:

```bash
# ANTHROPIC_API_KEY holds an OAuth access token with the org:admin scope
FEDERATION_ISSUER_ID=fdis_01SDCCSbTxrXDpWc1phhtcfK

curl https://api.anthropic.com/v1/organizations/federation_issuers/$FEDERATION_ISSUER_ID \
    -H 'anthropic-version: 2026-10-21' \
    -H "Authorization: Bearer $ANTHROPIC_API_KEY"
```